**Upsert tools in the Adobe Customer Journey Analytics plugin**

The Adobe Customer Journey Analytics plugin for Claude has four upsert tools, meaning tools whose names start with `upsert_`. They are the final four entries in the list of 24 tools on the plugin's Claude marketplace page:

```
upsert_Segment
upsert_CalculatedMetric
upsert_Audience
upsert_Project
```

Each name ends in a singular noun for the kind of item concerned.